Supersurf, the surfing plugin in the Claude marketplace, is made up of two components. The first is a connector, also named Supersurf, which connects to mcp.supersurf.app. The second is called supersurf-forecast, and it answers questions about where and when to surf from Supersurf's forecasts. Both appear in the plugin's listing under the heading "What's included".